Token count is the number of text chunks, each with a numerical ID, that an input is split into, and it cannot be determined from character count alone. A 100-character URL costs more tokens than a 100-character sentence. Because Claude usage is measured in tokens, two inputs of identical length can contribute different amounts toward a rate limit or an API bill.